A list of resource templates from a Model Context Protocol (MCP) server may not be finished after one response. To indicate that further results might exist, a server on version 2026-07-28 can include a string marking the position just after the last item it returned. The token is opaque and the field is optional. In a `ListResourceTemplatesResult`, returned for `resources/templates/list`, this pagination token is `nextCursor`.